Which failures deserve another try? The author of a genealogy report builder on `claude-opus-5-6` currently gives up on any error while picking up a long, unfinished family history.

The builder uses Resumable Messages on the Claude API (beta, header `resumption-2026-10-08`), where a resuming request carries a token to continue the turn. Send that request again with the same token after:

- a 429 error
- a 5xx error, including a 529 with the code `resumption_token_check_unavailable`
- a stream `error` event
- a response that never arrives

Two groups need different handling. A 400 error with a `resumption_` code calls for the fix that belongs to that code. An error with a `thread_` code follows the thread error steps for message threads.

Retries have a cost: the API bills each one that it serves, and server tools can run again.